A former chef who now codes is building software for restaurant suppliers. His idea, an agent that prepares a price summary every Monday, keeps growing in his head, and he cannot decide what the first version should include.

The launch-your-agent skill for Claude Code, from the repository anthropics/launch-your-agent, handles that scoping on Claude Managed Agents. It interviews him about what he wants to build and scopes a v0, the first version. It launches the v0 in his own account, grades it against his own definition of done, and iterates. A scheduled deployment is added only if the agent should run on a clock, which his Monday summary does. The larger ambitions are kept: everything bigger than the v0 is laid out as an explicit v1/v2 plan.